**Q: Seems restrictive that a Stable MCP extension can't ship a behavior change whenever its maintainers like. What's the reasoning?**

Implementers need to know the dates on which behavior may change. SEP-3392 (Extension Lifecycle, created 2026-09-25) gives them those dates by letting a Stable extension change only with a new core Model Context Protocol revision. Every request declares its protocol revision, so a change tied to a new revision has a defined place to take effect, and peers still on an earlier revision are not broken.

The rule matched what repositories were doing when the SEP was written. `ext-tasks` snapshotted its schema by core revision, and `ext-skills` pinned its stable specification to `2026-07-28`. Editorial fixes that change no implementation requirement are still allowed at any time.